**`CanStartRawRecording()` errors in a Zoom Meeting SDK bot**

`CanStartRawRecording()` is the check a Zoom Meeting SDK bot makes on `IMeetingRecordingController` before starting raw recording. The Zoom plugin's Meeting SDK Bot (Linux) guide treats an error from it as denied permission. The fix is to open Admin → Account Settings → Meeting → In Meeting (Advanced) and enable "Allow access to raw data (audio, video, sharing) for Meeting SDK". A "Raw Data" entitlement from Zoom support is required.

```cpp
if (ctrl->CanStartRawRecording() == SDKERR_SUCCESS) {
    SDKError err = ctrl->StartRawRecording();
}
```